The shell profile that Henrik copied from a teammate sets `DO_NOT_TRACK`. He wonders whether that line explains why his code-review instructions from claude.ai are missing in Claude Code.

It depends on his version. Syncing skills, the instruction sets enabled for a claude.ai account, normally requires a `/login` sign-in plus feature-flag fetching when `CLAUDE_CODE_SYNC_SKILLS` isn't set. Both `DISABLE_TELEMETRY` and `DO_NOT_TRACK` turn feature-flag fetching off. On Claude Code v2.1.341 or later, however, a terminal session that sets only `DISABLE_TELEMETRY` or `DO_NOT_TRACK` can still sync. The exception ends if `ANTHROPIC_BASE_URL` also points at a host other than Anthropic's, in which case the session can't sync. Henrik can keep the variable, move to v2.1.341 or later, and confirm that the profile doesn't redirect `ANTHROPIC_BASE_URL` elsewhere.